Eight paths and a hundred hosts are the most that you can list to say where one Claude Tag Bundle credential applies. At least one host is always needed, and no single path entry can exceed 128 bytes. An empty host list or a 200-byte path entry makes the Claude Tag API (beta, Claude Enterprise organizations only) return `400` without an error code. The hosts go in `allowed_hosts` (Java, PHP: `allowedHosts`; C#, Go: `AllowedHosts`), and the paths go in `path_prefixes` (Java, PHP: `pathPrefixes`; C#, Go: `PathPrefixes`).